**Encoding parameter values for HTTP headers in MCP Streamable HTTP**

Under the Streamable HTTP transport of the Model Context Protocol (MCP), protocol version 2026-07-28, a server can annotate a tool parameter with `x-mcp-header`, and the client then mirrors that parameter's value into a header named `Mcp-Param-{Name}`. The client MUST encode the value first, so that it is transmitted safely and cannot be used for an injection attack.

Encoding begins by turning the value into a string. A `string` is taken unchanged, an `integer` is written in decimal (`42`, `-7`), and a `boolean` becomes lowercase `"true"` or `"false"`.

The resulting text is then checked against what HTTP allows. RFC 9110 limits field values to visible ASCII (0x21-0x7E), space (0x20) and horizontal tab (0x09). A value that cannot be safely carried as plain ASCII, for instance one with non-ASCII characters, control characters, or whitespace at its start or end, MUST be sent as the Base64 encoding of its UTF-8 representation:

```text
Mcp-Param-{Name}: =?base64?{Base64EncodedValue}?=
```

The opening `=?base64?` and closing `?=` signal that the text between them is Base64. Both markers are case-sensitive and MUST be written exactly as shown, in lowercase. Servers and intermediaries that need to inspect such a value MUST decode it, and a server MUST decode an encoded `Mcp-Param-{Name}` or `Mcp-Name` value before comparing it with the request body.

| Value | Why | Header sent |
| - | - | - |
| `"us-west1"` | plain ASCII | `Mcp-Param-Region: us-west1` |
| `"Hello, 世界"` | non-ASCII | `Mcp-Param-Greeting: =?base64?SGVsbG8sIOS4lueVjA==?=` |
| `" padded "` | outer spaces | `Mcp-Param-Text: =?base64?IHBhZGRlZCA=?=` |
| `"line1\nline2"` | newline | `Mcp-Param-Text: =?base64?bGluZTEKbGluZTI=?=` |

The third row shows that a space is a permitted header character, yet leading or trailing spaces still require encoding.